Finding out whether the allotropy library supports a vendor comes down to requesting its parser and catching any failure. In the code below, an exception is read as a lack of support and its message is printed. `Vendor` is allotropy's enum of instrument vendors.

```python
from allotropy.parser_factory import Vendor
from allotropy.parser_factory import get_parser

try:
    parser = get_parser(Vendor.BECKMAN_VI_CELL_BLU)
    print("Supported!")
except Exception as e:
    print(f"Not supported: {e}")
```

This check with `get_parser` is the one given in the supported-instruments reference for instrument-data-to-allotrope, a skill of Anthropic's Bio-Research plugin.